Before replacing only the key of an `oauth2_jwt_bearer` credential on a Claude Tag Bundle, check its `token_endpoint`: that HTTPS URL, where the JWT is exchanged for an access token, stays as it is when a new key arrives by itself. The key must also be sent whenever another `auth` field changes or the credential starts matching requests it did not match earlier. It is an unencrypted RSA private key in PEM format, is never returned, and goes in `private_key` on the Claude API's beta Update Bundle Credential endpoint.